**Annotated schema: tables for data exported from the Compliance API**

A client of the Claude Compliance API can encode several API behaviors directly in its storage. The column names below are the client's own, except `id` and `deleted_at`, which come from the API.

```text
activities      (id UNIQUE, payload, content_hash, run_ref)
chats           (chat_ref, deleted_at, content NULLABLE, content_hash, run_ref)
local_sessions  (session_ref, metadata, transcript NULLABLE, content_hash, run_ref)
remote_sessions (session_ref, transcript NULLABLE, content_hash, run_ref)
runs            (run_ref, source_endpoint, query_parameters, run_timestamp)
```

**`id UNIQUE`.** The Activity Feed delivers at least once. After a partial failure, a retry can bring back activities that were saved on the first attempt, so inserts should skip an `id` that already exists.

**`content_hash` and `runs`.** Chain of custody calls for a hash of each record's content, stored with the endpoint it came from, the query parameters used, and the time of the run. The `run_ref` column links every record to those last three values.

**Nullable `chats.content`.** A chat that a user deletes in claude.ai remains in the list with `deleted_at` populated, but its content is no longer served.

**No deletion column copied into `remote_sessions`.** Remote sessions run in the cloud, and a deleted one disappears from the list altogether. Its messages endpoint returns 404.

**Nullable `local_sessions.transcript`.** Local sessions run on users' machines. In an organization whose customer-managed encryption key cannot currently be used, their metadata is still listed while requests for transcript content return 503 Service Unavailable. The table must accept a row with metadata and no transcript.